Orienting Claude to the project, encoding commit and PR conventions, and steering bug investigations toward root causes are three jobs that Brendan MacLean handles with skills when he works on Skyline with Claude Code. Skills supply agents with expertise in an open format. On the MacCoss Lab's protein analysis codebase, his most-used ones include the three that do these jobs: a skyline-development skill, a version-control skill and a debugging skill.